**My app calls Claude Opus 4.7 and I'm planning to move it to Opus 4.8. Does Claude Code have anything built in to help with that?**

Use the `/claude-api` skill. Claude Code 2.1.154, released on May 28, 2026, made two additions to that skill: support for Claude Opus 4.8, and migration guidance for going from Opus 4.7 to Opus 4.8. That second addition matches the move you are planning. It shipped in the same release that brought Opus 4.8 to Claude Code. Run `claude --version` first, because the 4.8 support and the 4.7 to 4.8 guidance were added in 2.1.154, and then invoke `/claude-api` in your session.